The shared responsibility model for self-hosted sandbox environments in Claude Managed Agents (beta) divides security work between Anthropic and the developer. In every environment, Anthropic secures the parts it runs: session and work queue integrity, multitenant isolation, and agent-context minimization. A developer who self-hosts takes on sandbox image hardening, network egress, storage of the environment service key, isolation of untrusted workloads, per-session credentials, tool permissions, log retention, and the local copies of memory stores that the worker keeps in the sandbox.